**What header do Managed Agents calls need, and is the viewer still beta?**

*Setup checklist: required header for Claude Managed Agents? Also, I heard that the session viewer is generally available for newer models. True?*

The required beta header is `managed-agents-2026-04-01`. Beta headers give access to experimental features before they become part of the standard API.

What you heard about the viewer is wrong. The session viewer, the Claude Console tool for inspecting what an agent did in a session, is in beta on every model. That status applies on both supported platforms, the Claude API and Claude Platform on AWS. It is always on for Managed Agents, so your checklist needs no step to enable it, although only Developers and Admins can access it.